When a shell command finishes in a container you run for Claude Managed Agents, its output travels to Anthropic's control plane so that the model can read it. The command's input passes through the same control plane. This arrangement follows from what self-hosting moves: tool execution comes to your infrastructure, while Anthropic's orchestration layer keeps running the agent loop. The environment type that works this way is the self-hosted sandbox, configured with `config.type: "self_hosted"`.